A backend developer at a recruiting agency gets three tickets in one week: let recruiters dial candidates from the customer database, build a server that reacts to Zoom events and then makes API calls, and check a candidate's browser and connection before an interview starts.

The `zoom-general` skill in the partner-built Zoom plugin for Claude (anthropics/knowledge-work-plugins) indexes a guide for each. "Zoom Phone Smart Embed CRM Integration" integrates Smart Embed events, Phone APIs, and CRM workflows with migration-safe data handling. "Rivet Event-Driven API Orchestrator" builds a Node.js backend that combines webhook handling and API orchestration with Rivet. "Probe SDK Preflight Readiness Gate" runs browser, device, and network diagnostics before launching meeting or video session workflows.

The files are `use-cases/zoom-phone-smart-embed-crm.md`, `use-cases/rivet-event-driven-api-orchestrator.md`, and `use-cases/probe-sdk-preflight-readiness-gate.md`.